Extended thinking, vision capabilities, and prompt caching are advanced Claude features that a developer may want to configure and optimize while building on AWS. Claude Academy lists that skill among the things a learner can do after finishing its course on using Claude models through the AWS Bedrock API. The course is called "Claude with Amazon Bedrock".